**What does the config look like for a Claude Code hook that reminds Claude of things after the conversation gets compacted?**

Put it in `.claude/settings.json` at the root of your project. It uses the `SessionStart` event with the `compact` matcher, and whatever the command prints lands in Claude's context:

```json
{
  "hooks": {
    "SessionStart": [
      {
        "matcher": "compact",
        "hooks": [
          {
            "type": "command",
            "command": "echo 'Reminder: use Bun, not npm. Run bun test before committing. Current sprint: auth refactor.'"
          }
        ]
      }
    ]
  }
}
```

A fixed `echo` string isn't required. Swap in any command that generates output at run time. For instance, `git log --oneline -5` gives Claude the recent commits after compaction has summarized the conversation to free up context space.